**Keeping Claude Code's automatic recovery working behind a gateway**

Claude Code recovers from errors automatically by recognizing how they are worded. If a gateway repackages a provider's error inside a custom envelope, that match fails and recovery breaks, unless the message in the envelope includes a `capability_rejected:` token. Those tokens are what a Claude apps gateway puts in place of cloud providers' error wording. Outside that case, an LLM gateway for Claude Code has to meet the requirement to return upstream errors unmodified.